**`workflow_run.status_idle` gives no reason**

`workflow_run.status_idle` reports that a dynamic workflow run in Claude Managed Agents (beta) is idle, without saying whether the budget or your interrupt caused it. Check the session's `stop_reason` for `budget_reached` to tell. The session may be reporting `requires_action` instead, because a call waits on your client. In that state, look for a `session.thread_status_idle` event with `stop_reason` `budget_reached` from one of the session's threads, or compare the session's `usage.list_cost` with its budget.